Adding `offline_access` to `login_scopes` changes what happens when a developer's terminal login token for a self-hosted Claude Managed Agents server expires. Without it, the developer runs `cma-server-admin login` again. With it, the `ant` CLI renews the token. `login_scopes` is a field of the issuer entry, the identity provider's block under `auth.issuers` in the server's settings file:

```yaml
login_scopes: [openid, cma-server.access, offline_access]
```